**Where the native SDK's paths go in a C++/CLI wrapper project**

Connecting a C++/CLI wrapper project to a native SDK takes three entries. The SDK's include folder is entered under C/C++ → General → Additional Include Directories. Its lib folder belongs in Linker → General → Additional Library Directories, and its `.lib` file (shown as `native_sdk.lib`) is listed in Linker → Input → Additional Dependencies. Two more values sit under Configuration Properties → General: `/clr` for Common Language Runtime Support and v4.8 for .NET Target Framework. These five settings are the Project Properties step in the Zoom plugin's Video SDK Windows UI guide, in Anthropic's knowledge-work-plugins repository.